**A jq filter for `text_delta` events from Claude Code**

The jq expression below selects `stream_event` lines whose delta type is `text_delta` from the `stream-json` output of `claude -p`, Claude Code's non-interactive mode, and prints only their text:

```bash
claude -p "Write a poem" --output-format stream-json --verbose --include-partial-messages | \
  jq -rj 'select(.type == "stream_event" and .event.delta.type? == "text_delta") | .event.delta.text'
```

Two jq flags shape the display. `-r` emits raw strings with no quotes around them, and `-j` joins the pieces without newlines, so the tokens stream continuously.